Middleware ordering in the Anthropic SDK follows registration order, and each middleware (code that intercepts a request and its response) wraps the next. This Python client registers logging first and timing second:

```python
from anthropic import Anthropic


def logging_middleware(request, call_next):
    print("logging before")
    response = call_next(request)
    print("logging after")
    return response


def timing_middleware(request, call_next):
    print("timing before")
    response = call_next(request)
    print("timing after")
    return response


client = Anthropic(middleware=[logging_middleware, timing_middleware])
```

Each attempt to send a request prints `logging before`, `timing before`, `timing after`, `logging after`. The first entry handles the request first and the response last.